**Q: Parent channel level in the Claude Tag Slack workspace resource: what's the ID attribute called?**

It is called `slack_channel_id`, the same name that the `slack_channel` level uses. In the `anthropic_beta_claude_tag_slack_workspace` resource of the Anthropic Terraform provider, a public beta, the `sources` attribute reports which settings level a setting comes from, and `slack_parent_channel` is one such level. For `enabled` (whether Claude is on) and `environment_id` (the environment Claude's sessions run in), the paths are:

```
sources.enabled.slack_parent_channel.slack_channel_id
sources.environment_id.slack_parent_channel.slack_channel_id
```

Each is a read-only string that holds the parent channel's identifier, starting with `slch_`. The enclosing block, `slack_parent_channel`, is what marks the identifier as belonging to the parent channel.